Nobody at a genealogy research startup wants the family-history writer cut off without warning. The product manager asks for a message in her inbox when the month's Claude API spending passes a figure she picks, and a developer starts sketching a cron job to send it.

The Claude Console can send that email itself, on one condition: Anthropic must bill the organization directly. Email alerts are set up for a workspace, which is a project's or team's separate area of usage on Claude Platform, and they fire when its spending reaches the chosen amount.

Open the Spend limits page at `platform.claude.com/spending/spend-limits` and select the workspace from the dropdown under **Workspace limits**. Beside **Email notifications**, click **Add notification** or **Edit**, and choose the amount. The **Monthly spend limit** setting on the same page is the control that caps spending.